Amara manages a pharmacy team and had Claude produce a shift handover sheet during a chat conversation. Now she is thinking of putting it out as a published page, or recreating it in a desktop session on her own computer. Her Claude Enterprise organization has activated HIPAA compliance and accepted Anthropic's Business Associate Agreement (BAA).

What she made is an artifact, and its coverage depends on where it lives. Artifacts in chat are covered as Eligible Services under versions of the BAA accepted after December 2, 2025. That coverage applies to artifacts in chat only.

Both of her ideas fall outside it. Published artifact pages are not covered, and neither are artifacts in Cowork (local mode) or Claude Code (local mode), where sessions run on a member's own computer. This holds even if those options are accessible in her organization. To stay under the BAA, Amara keeps the sheet in chat.